**Planning-first workflow example: a document conversion tool**

The planning-first workflow in Claude Code moves from context to plan to code, and building a document conversion tool illustrates it. For context, you ask Claude to examine existing tool examples and helper functions. For the plan, you ask it to lay out the implementation steps, without code yet. The final request is for the actual code that implements the conversion tool.